A virtual camera needs an object to push its frames through, and in the Zoom Meeting SDK that object is an `IZoomSDKVideoSender`. The class receives it as the first argument of one callback, saves it for later sending, and in the Zoom plugin's Windows example clears it to `nullptr` inside `onUninitialized`. The callback that delivers the sender is `onInitialize` on `IZoomSDKVideoSource`, with this signature:

```cpp
void onInitialize(IZoomSDKVideoSender* sender,
                  IList<VideoSourceCapability>* support_cap_list,
                  VideoSourceCapability& suggest_cap) override
```